Ahead of a team reorganization, Oksana wants a list of the access tokens her colleagues created for MCP tunnels, showing which ones are tied to one tunnel and which are broader. The shared note she inherited has names but nothing about scope.

The `tunnel_token_minted` activity in Anthropic's Compliance API supplies it. The activity feed records one when an access token for MCP tunnels is created.

```
GET /v1/compliance/activities?activity_types[]=tunnel_token_minted
```

Each activity has `token_id` and may have a `token_name`, which is optional. The optional `tunnel_id` settles the scope question: it is the id of the one tunnel that the token is limited to. For a token that is not limited to one tunnel, `tunnel_id` is absent, so Oksana sorts the results into two groups by whether that field has a value.